**Anthropic.GoogleCloud 1.0.0 (Anthropic C# SDK)**

Anthropic.GoogleCloud 1.0.0 is a release of the Google Cloud package in the Anthropic C# SDK, which is developed in the anthropics/anthropic-sdk-csharp repository. It came out on 2026-10-21 and added support for a new API version, 2026-10-21, so the release date and the API version identifier are the same date. The release notes listed this addition twice: once as a feature and once under breaking changes. Version 1.0.0 arrived one day after version 0.3.0, which was dated 2026-10-20.